**Q: I want a server-side bot that sits in a Zoom meeting and ends up producing a recording I can store myself. What does the pipeline look like?**

The Zoom plugin's `meeting-sdk/linux` skill describes a recording bot architecture for the Zoom Meeting SDK on Linux that fits this need. It runs in six steps:

1. Join the meeting.
2. Call `StartRawRecording` to gain access to raw media.
3. Subscribe to both audio and video.
4. Write the YUV data (raw video) and the PCM data (raw audio).
5. Merge the two with FFmpeg.
6. Upload the result to storage.

The skill recommends raw recording like this when the bot must own the PCM and YUV media itself.